**Timeline: IDC's Study of Claude Code in 2026**

**Q1 and early Q2 of 2026: interviews.** IDC spoke with engineering leaders at companies across four sectors: financial services, manufacturing, healthcare, and professional services. It asked how they use Claude Code, which parts of the software development life cycle yield the most value, and what the tool means for the future of their teams' work. At that point, most of the organizations had been in broad production use for only a matter of months.

**December 3, 2026: Anthropic shares findings.** Anthropic published "Understanding the business value of Claude Code," which presented results from the IDC Business Value Solution Brief for Claude Code. Anthropic was the sponsor of the study. Its subjects were four U.S. organizations, and it estimated the effect of Claude Code on developer time savings, on the speed of software delivery, and on code modernization.

**Results shared on that date.** Two of the reported figures correspond to the first and third of those areas:

- On developer time, IDC said that software engineering teams using Claude Code reported saving 46.7% on average across the four organizations. In a 40-hour week, that equals 18.7 hours of capacity for each developer.
- On modernization, IDC said that code modernization and migration initiatives were happening over 50 percent faster on average, which brought long-deferred migrations within reach.